Claude Duet, Anthropic's proactive agent app, changes how a person and Claude work together in two ways. First, Claude Duet comes to the user first. Second, the user messages it in one ongoing thread, either by typing or by voice. Because there is a single thread, a quick reply and a weeklong project both start in the same place.